After a long weekend, a contracts manager named Hyun-woo faces a crowded inbox and needs to know which messages matter for legal work. If his email is connected, `/brief daily` in the legal plugin of Anthropic's anthropics/knowledge-work-plugins repository addresses this. The `/brief` skill tells Claude to scan email for six kinds of item:

- new contract requests or review requests
- compliance questions or reports
- responses from counterparties on active negotiations
- flagged or urgent items from the legal team inbox
- communications from external counsel
- regulatory or legal update newsletters

A counterparty's reply on a deal Hyun-woo is negotiating therefore falls within the scan, as does a note from outside lawyers. The scan depends on the connection: without connected email, these items are not checked for the morning summary.